A startup is retiring its inventory product, and its operations lead, Gareth, is working through the shutdown checklist. He removed the company's plugin from the Claude directory by selecting **Delist plugin** in the developer portal, and now he wants to do the same for the company's connector.

The two kinds of listing are removed in different ways. A plugin is delisted from the developer portal at claude.ai/directory/manage, through the plugin's menu or its **Settings** tab. A connector is delisted by email. To remove the connector from the directory, Gareth writes to:

```text
mcp-review@anthropic.com
```

The portal remains the place to edit a connector's description, categories, icon, and other listing details while it is listed, but the removal request itself goes to that address.